# Before and after: five behaviors extended in Claude Code 2.1.281

Several entries in the 2.1.281 release of Claude Code, Anthropic's agentic coding tool, take an existing feature and make it cover more cases. The table sets the earlier limit beside the new behavior.

| Feature | Earlier | In 2.1.281 |
|---|---|---|
| `--agents` flag | Took inline JSON | Also takes the path to a JSON file when used with `-p`, and allows an empty `prompt` |
| `/batch` command | Ran only inside a git repository | Also runs where a WorktreeCreate hook provides the agent worktrees |
| "Prompt is too long" recovery | In a session dominated by one very large first prompt, that prompt was left out of the summary | That prompt is summarized on its own |
| Plugin hook-failure errors | Did not name the plugin | Name the offending plugin |
| Dangerous-rm check | Flagged a narrower set of removals | Flags three more target patterns |

The additional `rm` patterns are a removal at a shell variable followed by a top-level directory name, a removal at a variable derived from the working directory, and a removal at a backslash-only target.

Alongside the clearer hook errors, `claude plugin validate` gained a warning. It appears when a shell-form hook leaves `${CLAUDE_PLUGIN_ROOT}` without quotes, a form that breaks on plugin paths containing spaces.

Note that the `-p` condition belongs to the file-path form of `--agents`; inline JSON remains accepted.